Claude Managed Agents, Anthropic's API suite for cloud-hosted agents, includes what Anthropic calls production-grade agents: secure sandboxing, authentication and tool execution are handled for the developer. It also provides long-running sessions. These sessions operate autonomously for hours, and their progress and outputs persist even through disconnections, so a dropped connection does not erase what the agent has done.